**Memo to new teammates: reading the weekly digest from our Field monitor agent**

You will see a new dated page each week in the field-watch database in Notion. It is written by Field monitor, a quickstart template for Claude Managed Agents meant for teams that need to keep pace with a quickly changing technical area. It scans software blogs for a chosen topic and reports what changed. The template's console key is `field-monitor`, and the agent's metadata has `template: field-monitor`.

Start with the headings. The agent's prompt tells it to group material into clusters by theme, so you should not expect one section per website. A cluster's title is supposed to state a claim or a shift. The prompt's own example of a good title is "inference-time scaling beats more params for reasoning", and its example of a poor one is "5 papers about o-series models".

Under each heading the prompt asks for three things:

- a synthesis one paragraph long,
- the two or three strongest sources,
- a "so what" line saying whether a builder should work differently today or the finding is lab-only.

If you have two minutes, read the "so what" lines. Apart from the clusters there is a "who to follow" delta, which lists the people whose posts drove the most discussion in the window, judged by HN points, citations and RT velocity.

Some items you saw during the week may be absent. The prompt instructs the agent to be ruthless about signal: a paper that repeats a known result on a new benchmark counts as noise, while a post describing what broke after shipping to production counts as signal.